**Two small chores that stopped repeating**

A technical writer uses Code sessions in Claude Desktop to maintain a product manual. Two habits slow her down: she reaches for the mouse to move between search matches, and she keeps a sticky note reminding her to reselect her preferred model.

Claude Desktop v1.12603.1 (2026-06-11) addressed both. In-app search gained Find Next and Find Previous keyboard shortcuts, which move forward and backward through the matches of a search. In Code, the model picker, the control for choosing which model to use, began remembering the user's last model choice.

On that version or a later one, she runs a search and steps through the results from the keyboard. She also picks her model once in the Code model picker, which keeps that choice as her last selection.